The 2026 State of AI Agents Report on claude.com breaks its optimism results down by company segment, counting only decision makers at director level or above who use only off-the-shelf AI agents. Asked about the role agents would play at their organization in 2026, 78% of startups and SMBs (small and mid-sized businesses) were very optimistic and 22% somewhat optimistic. Enterprises split 64% very optimistic and 36% somewhat optimistic. Mid-market respondents answered 38% very optimistic and 53% somewhat optimistic.